A PHP page that prints Claude's reasoning above its answer shows a blank area if it relies on default settings with Sonnet 5+, Opus 4.7+, or Fable and Mythos 5, 5.1 or 5.2. These models omit thinking text unless the request opts in, leaving `$block->thinking` empty. To fill that area with a summary of the reasoning, the Anthropic PHP SDK call sets the `display` key of `thinking:` to `summarized`.

```php
thinking: ['type' => 'adaptive', 'display' => 'summarized'],
```